A dated digest page in Notion, filed under the team's field-watch database, is the end product of one Claude Managed Agents quickstart. To get there, the instructions direct the agent to look through arXiv, Hacker News, lobste.rs and high-signal blogs for posts on a given topic, covering a lookback window of 7 days by default. The template carrying these instructions is Field monitor.